For a seminar, a third-year student is assigned a little-known state court decision and enters only its name when preparing for in-class questioning. If Claude doesn't know the case well, the cold-call-prep skill in the Law Student plugin (anthropics/claude-for-legal) tells it to say so. The skill supplies the wording: "I don't have a reliable read on this case — paste the text or casebook treatment and I can work from that. Otherwise my questions are educated guesses."

That message admits the gap, asks for material and warns about the quality of questions produced without it. The student's practical step is to paste in the opinion or the casebook's treatment of it, since the skill predicts questions confidently when it has the actual text to work from.